Claude for Manufacturing blocks a line when a rate it needs is set in neither route, meaning neither an `MFG_*` environment variable nor the plant's rates page. The skill names the missing rate and both ways to set it, says which lines are blocked, and quotes everything the rate does not touch. Downtime cost per hour has its own behavior: when it is not set in either route, `daily-production-report` prices scrap only and states plainly that downtime is unpriced.